**Change request: remove the Kustomize-deployed MCP tunnel install from cluster B**

**Scope.** One install of a Claude Enterprise MCP tunnel, deployed with `kubectl apply` through Kustomize under the name `mcp-tunnel`. Cluster A keeps serving the tunnel and has passed its test call. All commands use cluster B's context.

**Method.** Installs deployed with `kubectl apply` follow the Helm instructions wherever the tool has none of its own. On Helm, the stop sequence ends with `&& helm uninstall mcp-tunnel -n mcp-tunnel`. This change leaves out that command and the `&&`.

**1. Stop.**

```bash
kubectl -n mcp-tunnel scale deployment/mcp-tunnel --replicas=0
kubectl -n mcp-tunnel wait --for=delete pod --timeout=330s \
  -l app.kubernetes.io/instance=mcp-tunnel,app.kubernetes.io/component=gateway
```

If the wait times out, inspect `kubectl -n mcp-tunnel get pods` for a stuck pod before retrying. When the pods are gone, delete the resources in this install's manifests from the cluster.

**2. Owner actions.** An Owner revokes this install's tokens, then its certificate authority (CA) if nothing else uses it.

**3. Delete Secrets.** List them with `kubectl -n mcp-tunnel get secrets`, because replacing a connect token or your own CA changes a Secret's name. The candidates are `mcp-tunnel` (CA and server certificate, stored by setup), `tunnel-connect` (connect token), `tunnel-setup` (setup token), `tunnel-ca` (your own CA) and `tunnel-tls` (your own server certificate). Edit the first command to name each one found.

```bash
kubectl -n mcp-tunnel delete secret mcp-tunnel tunnel-connect
kubectl -n mcp-tunnel get pods,secrets
```

**Acceptance.** The listing shows nothing from this install. Renewal pods that stay are expected only on Argo CD. If a failed setup Job or its pods appear, remove the Job and its objects:

```bash
kubectl delete job,sa,role,rolebinding,netpol -n mcp-tunnel \
  --field-selector metadata.name=mcp-tunnel-setup
```